A high school history teacher is preparing a unit on inventions and wants to include modern AI. Her draft slide credits a single discovery for tools like Claude, and she suspects that the story is too simple.

Her suspicion is right. Large language models (LLMs) like Claude were made possible by several things: algorithmic breakthroughs such as the transformer architecture, vast training datasets, and powerful computing. A better slide lists all three, covering the methods, the data the models learn from, and the computing behind them.

For background before class, she can watch the video in "Generative AI fundamentals," a lesson in Claude Academy's AI Fluency Framework Foundations course. It traces this technological journey from the algorithmic advances through to the datasets and the computing power.